**Which Claude plans are offered credits for API use each month**

Subscribers on Claude Max, Claude Ultra, or Claude Team are the ones for whom Anthropic offers a recurring monthly credit toward API use. To check on it, they open their linked organization in the Claude Console and look at Settings > Billing, which shows how much each credit is worth and when it expires. The name for this benefit is monthly API credits.